# Lecture notes: the late Opus 4 series

Three models close the Opus 4 series on the Claude API, and all three have a 1M-token context window.

**Claude Opus 4.6** is an older Opus. It supports adaptive thinking, a mode selected with `thinking: {type: "adaptive"}`, and that mode is the recommended one. Its maximum output is 128K tokens, and large outputs require streaming, meaning that the response is received incrementally.

**Claude Opus 4.7** narrowed the request surface. Adaptive thinking is the only thinking type, and both sampling parameters and `budget_tokens`, the manual thinking budget, are removed. The model is highly autonomous and strong on long-horizon agentic work, knowledge work, vision and memory.

**Claude Opus 4.8** is the most capable model of the series. It shares Opus 4.7's autonomy and its strength in long-horizon agentic work, knowledge work and memory, and its writing is clearer and warmer. The 1M window is billed at standard API pricing with no long-context premium. Because its API surface matches Opus 4.7's, the upgrade brings no new breaking changes: change the model ID and re-tune the prompts.

The Models API reports live limits and capabilities. With the Python SDK:

```python
m = client.models.retrieve("claude-opus-4-8")
m.max_input_tokens   # context window (int)
m.max_tokens         # max output tokens (int)

if caps := m.capabilities:
    caps.thinking.types.adaptive.supported
```

For Opus 4.8, the raw HTTP response lists the `adaptive` thinking type as supported and the `enabled` type as unsupported.